**Copy-paste example: three-message request in Python**

*Need a runnable multi-turn sample for the Claude Messages API, Python SDK. Short, please.*

This one sends a greeting, an earlier reply and a follow-up question to `claude-opus-5-6`:

```python
import anthropic

message = anthropic.Anthropic().messages.create(
    model="claude-opus-5-6",
    max_tokens=1024,
    messages=[
        {"role": "user", "content": "Hello, Claude"},
        {"role": "assistant", "content": "Hello!"},
        {"role": "user", "content": "Can you describe LLMs to me?"},
    ],
)
print(message)
```

Prior turns are entries in the `messages` list, each with a `role` and a `content`. They are all included because the API is stateless by default and needs the full history with every request. The `"Hello!"` line is hand-written, which is allowed for earlier `assistant` messages. The reply arrives as an `assistant` message whose `content` is an array of blocks.